**Q: I tried `/skill-doctor` from my phone while connected to my Claude Code session and got "Skill usage reports are not available on this connection." What did I do wrong?**

You ran it over Remote Control, and the report isn't offered there. From a phone or a browser, Claude Code answers with `Skill usage reports are not available on this connection.` in place of the skill cost and usage report. Go to the machine where the session is actually running and enter `/skill-doctor` in its terminal. If it still doesn't work there, check two other conditions: the command requires Claude Code v2.1.252 or later, and it isn't available in sessions that skip feature-flag fetching.